An engineering manager at a logistics startup is drafting next quarter's tooling budget. His team wants a deep automated check before large merges, and he needs a per-review figure.

The check in question is ultrareview in Claude Code, a research preview in which a fleet of reviewer agents examines a change in a cloud sandbox. Once any free runs are used, one review typically costs $5 to $25, and the size of the change decides where it lands in that range. The team sees the number before committing: running the command opens a launch dialog whose estimate matches that typical cost.

```text
/code-review ultra
```

On a Team or Enterprise plan there are no free runs, so he should budget from the first review. Pro, Max, and Ultra accounts get 3 free runs once. Pricing may change during the preview.